**The release we'd fall back to is self-hosted Claude Managed Agents 0.16.x. Anything special about going back that far?**

Two hazards apply to 0.16.x and earlier. The first concerns redeploying, meaning running the old release on the migrated database. Sessions that the new release served can fail or end once you have rolled back, and they can lose their `/workspace` files.

The second concerns sandboxes that run on Google Kubernetes Engine (GKE). Go back to 0.16.x or earlier only if the cluster is still on GKE 1.35. Choosing a database restore over a redeploy doesn't get around this, because the condition holds for both methods. Check the cluster's version before you commit to that release.